**New to this: a former customer shows as Unlinked and wants to come back. Do I make a fresh user profile?**

Reuse the one they already have. In Claude Platform OAuth Linked billing (beta), **Unlinked** means the customer's connection, the tie between their Claude organization and their user profile in your organization, has ended. To restore it, send the customer to approve your app again with that existing user profile (`uprof_…`).

No unlink step is needed first, since no active connection remains. Avoid creating a second profile for the same customer, because their usage history would then be split between the old profile and the new one.